Setting the `language` field of Claude Code's `spellcheck` setting to a dictionary that your checker program lacks leaves the checker with nothing to check against. The same problem arises if you leave `language` out and the checker has no default dictionary. Two fixes are available: install the needed dictionary, or point `language` at one that is already installed. Claude Code reports this condition in its debug log, which you get by running `claude --debug`, as a missing-dictionary error in the `[spellcheck]` lines.